When a state's index page could not supply policy links, the fraud-detection skill's checklist (`state-policy/STATES.md`, in Anthropic's healthcare plugin) recorded another route. Archival per-section PDFs at `/kw/pdf/<slug>.pdf`, which the curl command-line client retrieves with no login, are available despite a portal app that has an AMA license click-through and no static index; that portal is Wisconsin's ForwardHealth Online Handbook. A broken link list on the new pa.gov site meant that a `site:` search was used to locate Pennsylvania's PROMISe handbooks and its billing-guide PDFs for each provider type.